**Worked example: revising a draft under the initiating-coverage skill**

Suppose Claude has drafted a company research document for Task 1 (Company Research) of the initiating-coverage skill, from the equity-research plugin in Anthropic's financial-services repository. The draft can be tested against the skill's instructions in three passes.

The first pass checks length, because each section must meet its minimum word count. Company Overview, Company History and Industry Overview each target 800-1,200 words. Products & Services and Competitive Landscape target 700-1,000, while Customers & Go-to-Market and Market Opportunity target 500-700. Management Team targets 1,000-1,400 and Risk Assessment 600-900, which completes the nine sections. A Company Overview of 650 words would therefore need expanding.

The second pass checks coverage. The overview has to explain in plain English what the company does, and also how it makes money, where it operates and how large it is in revenue, employees and customers. A history that stops at the founding story is incomplete, since it also needs a milestone timeline, strategic pivots, key acquisitions and developments from the last 1-2 years. A risk entry that only names a danger falls short too. The skill asks for a clear description, a quantified impact if possible, a note on likelihood and severity, and mitigating factors.

The third pass checks quality. Generic statements give way to specific examples and quantitative data, and description gives way to substantive analysis. Citations run throughout, key insights lead, the tone is professional and analytical, and the treatment stays objective and balanced.